**Q: Amazon Bedrock + Claude + PDFs. Supported? Any catch?**

Supported, with one catch. On Amazon Bedrock, Claude's PDF support covers all models and is available through the Messages API as well as Managed Agents. The restriction, which holds for both APIs, is that only base64 sources are accepted. A base64 source means the PDF is encoded and carried in the request itself, so a `file_id` reference to a Files API upload is not an option there. In Python, the document content block looks like this:

```python
import base64

with open("document.pdf", "rb") as f:
    pdf_data = base64.standard_b64encode(f.read()).decode("utf-8")

document_block = {
    "type": "document",
    "source": {
        "type": "base64",
        "media_type": "application/pdf",
        "data": pdf_data,
    },
}
```